`environment.updated` fires in Claude Managed Agents only when an update changes at least one field of an environment; a no-op update emits nothing. `environment.archived` has a similar rule, since archiving an environment that is already archived sends no event. `environment.deleted` is broader and fires even when the deleted environment had been archived beforehand. It leaves no object to fetch. The fourth webhook type in the group, `environment.created`, reports a newly created environment.